**Q: New to MCP. What does a simple request look like if my server just needs one text value from the user?**

Use form-mode elicitation, in which the server sends `elicitation/create` and the client shows the user a form for non-sensitive information. Under MCP specification 2026-07-28, these parameters ask for a GitHub username:

```json
{
  "mode": "form",
  "message": "Please provide your GitHub username",
  "requestedSchema": {
    "type": "object",
    "properties": {
      "name": { "type": "string" }
    },
    "required": ["name"]
  }
}
```

The user sees `message` as the description of what is wanted. The schema is still an object even though there is a single field: `name` is declared as a string under `properties`, and listing it in `required` makes it mandatory.